A production planner opens a fresh chat every morning and dreads explaining the shift pattern and machine rates all over again, or hunting for a settings file to attach. With the Claude for Manufacturing plugin, that repetition is designed out. The plugin lives in the anthropics/claude-plugins-official repository on GitHub and is a reference implementation that is not actively maintained. Its shared rules file, `shared/replies.md`, says the plant profile and the plant's rates are written once, by the `onboarding` skill, which starts when someone says "set us up". After that, every later run finds them with no folder, no project and nothing to upload. This works because the profile and rates are kept on private artifact pages that each skill looks up at the start of its run, so the planner can simply describe the day's task.